Cell encoding in the BigQuery REST API wraps every row value as a string inside `{"v": "..."}`, whatever the column type. The bigquery-api skill in anthropics/claude-tag-plugins gives these forms:

```
INT64      "42"
BOOL       "true"
TIMESTAMP  "1.7234567e9"
repeated   {"v": [{"v": ...}]}
struct     {"v": {"f": [...]}}
```

The `TIMESTAMP` string is a float count of seconds since the epoch. The skill's instruction is to parse values with the schema and not by eyeballing them.